**Fill in the blanks: complete a Message Batches call with a PDF (Python SDK)**

The Message Batches API accepts a list of Claude requests in one call. Five pieces are missing from this Anthropic Python SDK script, which asks `claude-opus-5-6` two things about the same PDF.

```python
import base64
import anthropic
import httpx2

pdf_url = "https://assets.anthropic.com/m/1cd9d098ac3e6467/original/Claude-3-Model-Card-October-Addendum.pdf"
pdf_data = base64.__A__(
    httpx2.get(pdf_url, follow_redirects=True).content
).decode("utf-8")

def entry(label, prompt):
    return {"__B__": label, "__C__": {
        "model": "claude-opus-5-6",
        "max_tokens": 1024,
        "messages": [{"role": "user", "content": [
            {"type": "__D__", "source": {
                "type": "base64",
                "media_type": "application/pdf",
                "data": pdf_data}},
            {"type": "text", "text": prompt},
        ]}],
    }}

client = anthropic.Anthropic()
message_batch = client.messages.__E__(requests=[
    entry("my-first-request", "Summarize this document."),
    entry("my-second-request", "Extract 5 key insights from this document."),
])
```

**Answers**

**A: `standard_b64encode`.** It encodes the downloaded bytes, and `.decode("utf-8")` turns the result into a string. This step runs once, and both entries share the resulting `pdf_data` while carrying separate prompts.

**B: `custom_id`.** This is the label of an individual request, and it is one of the entry's two top-level keys.

**C: `params`.** The other top-level key wraps `model`, `max_tokens` and `messages`. Those three fields sit inside it rather than beside the label.

**D: `document`.** A batch has no special PDF format. The content block is the one used in a regular Messages API call, and it goes into the `user` message's `content` before the prompt text.

**E: `batches.create`.** The full method is `client.messages.batches.create`, and its `requests` argument takes a list with one dictionary for each request.